To reach an open Claude Code session from Telegram, Discord or iMessage, you need Bun and a plugin for the platform. Configuration uses credentials that belong to you, such as the bot token for Telegram or Discord. The plugin you install is a channel, meaning an MCP server that pushes events into the session while it runs. Those three platforms are the ones included in the research preview of channels.